**Linking your own organization is for Testing only**

Linking a user profile to the organization that owns your app works for one app status, **Testing**, and for no other. Keep this in mind if Anthropic has limited your organization to billing customers under Claude Platform OAuth linked billing (beta): once the app has a different status, that profile no longer serves as the payer, and you need to name a profile belonging to a customer. The Claude API reports the refusal as `403 linked_billing_required`.